`ANTHROPIC_API_KEY` beats `ANTHROPIC_AUTH_TOKEN` when a self-hosted Claude Managed Agents server has both and calls a model gateway under the default `anthropic` provider: the gateway receives the key, not the token. Delete the key in the same change that introduces the token. A Docker Compose install keeps the key in `.env`. A Kubernetes install keeps it in the `cma-server-upstream` Secret, which has another name if your server values file sets `earlierNames: true`.